**Three ways to name an agent when a Claude Managed Agents session starts**

Claude Managed Agents (beta, header `managed-agents-2026-04-01`) separates the agent, a versioned resource that defines how Claude behaves, from the session, which is one instance of that agent within an environment. The `agent` parameter of the create-session call connects the two, and it takes one of three shapes.

A plain ID string selects whichever version of the agent is the latest. An object with `type: "agent"` fixes the session to a version that you name. An object with `type: "agent_with_overrides"` starts from an agent and then changes parts of its configuration for the one session being created.

The third shape suits short-lived departures from the stored configuration, such as testing another model or handing one session an additional tool, where publishing a new agent version would be excessive. It carries the agent's `id`, and it may carry a `version`. Leaving `version` out bases the session on the agent's latest version. Beside those, it can hold any combination of five overridable fields: `model`, `system` (spelled `system_` in the Ruby SDK), `tools`, `mcp_servers` and `skills`.

An override stays inside its session. The agent resource is not edited, no new version appears, and other sessions that reference the same agent run as they did before.

The create response describes what will actually run. Its `agent` object holds the configuration after the overrides have been applied, but `id` and `version` continue to point at the underlying agent and version. A developer who inspects a session with an unusual model can therefore still tell which agent it was derived from.